**Reference: the `groups` field of `actor` (Inference hooks)**

Inside the `actor` object of an Inference hooks request, `groups` lists the groups the requesting user belongs to. Inference hooks are available only to Claude Enterprise organizations, and Anthropic sends these requests to the organization's AI security server for an allow or deny verdict. Groups created in claude.ai and groups provisioned by the identity provider both appear. Each element is an object whose `name` gives one group:

```json
"groups": [{ "name": "Finance" }]
```

An empty list states that the user belongs to no groups. A null or absent value means something different: the groups aren't known.